**`APIError` with `status_code` 200 falls outside the fatal range (Managed Agents, Python)**

An `APIError` whose status is 200 signals an error event delivered inside a Claude Managed Agents event stream. The reference tool loop catches it together with other stream failures, and its raise condition covers only 400 to 499, minus 408, 409 and 429. Since 200 is below that range, the handler goes on to:

```python
print(f"Stream failed, reconnecting: {error}")
```

A one-second sleep and a new `sessions.events.stream(session.id)` follow. This applies to the beta sessions API in the loop built for Python 3.11+ and `anthropic` 2.19.0+.